**How to call the Claude API from a GitHub Actions job with Workload Identity Federation**

Workload Identity Federation (WIF) lets a GitHub Actions job trade a GitHub-signed OIDC token (a JWT) for a short-lived Anthropic access token. The workflow needs three things: the `id-token: write` permission, five environment variables on the job, and a step that saves the JWT to disk before your script starts.

```yaml
name: Call Claude
on: push

permissions:
  id-token: write
  contents: read

jobs:
  call-claude:
    runs-on: ubuntu-latest
    env:
      ANTHROPIC_FEDERATION_RULE_ID: fdrl_...
      ANTHROPIC_ORGANIZATION_ID: 00000000-0000-0000-0000-000000000000
      ANTHROPIC_SERVICE_ACCOUNT_ID: svac_...
      ANTHROPIC_WORKSPACE_ID: wrkspc_...
      ANTHROPIC_IDENTITY_TOKEN_FILE: /tmp/gha-jwt
    steps:
      - uses: actions/checkout@v5
      - name: Fetch GitHub OIDC token
        run: |
          curl -sS -H "Authorization: Bearer $ACTIONS_ID_TOKEN_REQUEST_TOKEN" \
            "$ACTIONS_ID_TOKEN_REQUEST_URL&audience=https://api.anthropic.com" \
            | jq -r .value > "$ANTHROPIC_IDENTITY_TOKEN_FILE"
      - name: Run your script
        run: |
          pip install anthropic
          python your_script.py
```

The organization ID is a UUID. The rule, service account and workspace IDs carry the prefixes `fdrl_`, `svac_` and `wrkspc_`. You must supply `ANTHROPIC_WORKSPACE_ID` when the federation rule, which is the Anthropic-side definition of which workflow runs may authenticate, spans more than one workspace.

In Python, `your_script.py` holds no key or secret:

```python
import anthropic

client = anthropic.Anthropic()

message = client.messages.create(
    model="claude-opus-5-6",
    max_tokens=1024,
    messages=[{"role": "user", "content": "Hello, Claude"}],
)
print(next(block.text for block in message.content if block.type == "text"))
```

Because the client is constructed without credentials, it takes its federation settings from the job environment. It opens the file named by `ANTHROPIC_IDENTITY_TOKEN_FILE`, exchanges the JWT when the first request goes out, caches the access token it receives, and renews that token on its own ahead of expiry.